**Q: My Claude Code Stop hook never fires when I hit Esc. Is it broken?**

No, that is how it is designed. A hook is a handler that Claude Code runs automatically at a given lifecycle event, and the `Stop` event fires when the main Claude Code agent has finished responding. Two other ways of ending a turn skip `Stop` entirely: an interrupt and an API error. Each has its own event. Register an `Interrupt` hook to react when an interrupt such as pressing `Esc` ends the turn (this event requires Claude Code v2.1.335 or later), and register a `StopFailure` hook to react when an API error ends it. If you want to observe all three kinds of ending, you need handlers on `Stop`, `Interrupt`, and `StopFailure`.